Two pairs of savings figures described the same winning Claude configuration in a measured migration on a frontier-hard eval. The flattering pair, -50% versus that model at high effort and -48% versus the old-model baseline, came from the single cheapest run made while selecting the winner. Averaging new runs of the winner gave the smaller pair, -46% and -43% on those same comparisons, with costs taken from the eval harness's token ledger. A cost-reduction report should carry the smaller pair, the fresh-run means.